Owen writes grant applications. Claude has drafted a long proposal for him as a Markdown document, and one paragraph is too stiff. He finds himself typing directions like "the third paragraph under the second heading, the one that starts with our mission," hoping Claude changes the right passage.

Claude Cowork, the paid-plan feature for multi-step tasks, lets him edit drafts in place. When Claude drafts a Markdown document in Cowork, Owen does three things: he highlights the text he wants changed, clicks "Edit with Claude," and types his request, such as making the tone warmer. Claude makes the edit right where he marked it, so he has no need to describe the passage's location in the task thread.